# `/skill-doctor` in Claude Code

`/skill-doctor` is a command run at the Claude Code prompt. It reports what each of your skills costs and how often each one gets used. It also flags skills that appear in Claude's skill listing yet have never been invoked, and skills supplied by plugins are included in that check. When the session is interactive, the report opens inside the `/plugin` manager, on its **Stats** tab.

```text
/skill-doctor
```